**Q: Which financial line items does `earnings-preview-single` pull, and how far back?**

Six line items over the last 8 quarters. In Phase 5, Financial Data Collection, this skill from the partner-built S&P Global plugin in Anthropic's `anthropics/financial-services` repository has Claude call the S&P Global MCP function `get_financial_line_item_from_identifiers` with these parameters:

```
period_type="quarterly"
num_periods=8
```

The six items are `revenue`, `gross_profit`, `operating_income`, `ebitda`, `net_income` and `diluted_eps`. After each line item's call returns, Claude appends the raw values to `/tmp/earnings-preview/financials.csv`. Margins and growth rates are not part of this step, because the skill leaves them to Phase 6.